**What values does `timeout` take in the Anthropic Python SDK? I want separate limits for connecting and reading.**

It accepts either a float, counted in seconds, or an `httpx2.Timeout` object. The object is the form that gives you separate limits, and you need `import httpx2` to use it.

```python
import httpx2
from anthropic import Anthropic

# 20 seconds for all requests
client = Anthropic(timeout=20.0)

# Granular limits
client = Anthropic(
    timeout=httpx2.Timeout(60.0, read=5.0, write=10.0, connect=2.0),
)

# Override per request
client.with_options(timeout=5.0).messages.create(
    max_tokens=1024,
    messages=[{"role": "user", "content": "Suggest a title."}],
    model="claude-opus-5-6",
)
```

A value passed to the constructor becomes the default for all of that client's Claude API requests, replacing the 10-minute default for non-streaming calls. `with_options()` overrides it per request. On timeout the SDK raises `APITimeoutError`, and timed-out requests are retried twice by default.